**`Bedrock\Client::fromEnvironment()` in PHP**

`Bedrock\Client::fromEnvironment()`, available after `use Anthropic\Bedrock;`, creates the PHP client for Claude on Amazon Bedrock (`bedrock-runtime`). Requests go through `$client->messages->create` with the named arguments `maxTokens`, `messages` and `model`. The example uses the global endpoint; passing `'us.anthropic.claude-opus-4-6-v1'` instead selects the US regional endpoint (CRIS). Claude Opus 4.6 requires an SDK version from before API version `2026-10-21`.

```php
<?php

use Anthropic\Bedrock;

$client = Bedrock\Client::fromEnvironment();

$message = $client->messages->create(
    maxTokens: 256,
    messages: [
        ['role' => 'user', 'content' => 'Hello, world']
    ],
    model: 'global.anthropic.claude-opus-4-6-v1',
);
```